**The first content block may not be the answer**

Code that takes `content[0]` from a Claude API response assumes the answer is in first position, but a thinking block can occupy that spot. Selecting by block type is the safe approach: look through `response.content` for the block whose `type` equals `"text"` and read its `text`. Anthropic's Claude Cookbook PDF notebook, which uses the Python SDK with `claude-sonnet-5-5`, does this with `next()` over a generator expression:

```python
next(block.text for block in response.content if block.type == "text")
```